# Decision guide: how much independence to give Claude Code

**You trust the general direction of a task and want few interruptions.** Use auto mode, which drops routine permission prompts. A classifier model checks actions before they run and blocks those it considers risky. It watches for actions that exceed what you asked for, actions aimed at infrastructure it doesn't recognize, and actions that obey hostile content Claude has read. With Claude Code v2.1.283 or later, auto mode is already the built-in starting mode for interactive terminal and VS Code sessions, whatever your plan or provider.

**The operation is sensitive.** Review it yourself. Auto mode cuts down on prompts, but it gives no guarantee of safety and can't stand in for your review.

**You want Claude to push ahead, yet still ask permission.** Auto mode has a second effect: it encourages Claude to continue without pausing for clarifying questions, although Claude still asks if your prompt or a skill explicitly depends on that. To get stronger autonomous behavior while staying in a mode that prompts you, set the Proactive output style instead of switching to auto mode.

**You want a project's sessions to begin with research and a proposal.** Make plan mode the default. For terminal sessions, put this in the project's `.claude/settings.json`:

```json
{
  "permissions": {
    "defaultMode": "plan"
  }
}
```

That file has no effect on the starting mode of conversations begun by the VS Code extension, which ignore project settings for this purpose. For those, add the following to your VS Code user or remote settings:

```json
{
  "claudeCode.initialPermissionMode": "plan"
}
```